**Briefing: common questions about the Railway plugin for Claude Code**

*What can it manage?*
From Claude Code, the Railway plugin manages these parts of the Railway platform: services, environments, deployments, databases, object storage, networking and observability.

*Is it only a deployment tool?*
Its listing on the Claude plugin marketplace says it is broader. The listing presents it as a comprehensive skill for the full Railway lifecycle, which includes creating projects, provisioning databases, deploying code, configuring environments and debugging production issues.

*How does someone give it instructions?*
The user asks Claude, in natural language, to manage their Railway infrastructure. The listing offers sample requests that span the lifecycle. "Create a new Postgres database for my project" and "Create an S3 bucket in the Amsterdam region" provision resources. "Deploy my app to Railway" releases code. "Show CPU and memory metrics for my service" and "Check why my deployment is failing" deal with a service's operation and its problems.

*What reference material comes with it?*
There are five reference modules. One handles project and service setup. A second addresses code deployment and includes build log streaming. A third covers the configuration of environments and variables, template syntax included. Operational monitoring, with metrics and log queries, is the subject of a fourth. The remaining module provides direct access to Railway's API and documentation.